# Anatomy of a spend limit object in the Claude API

A spend limit caps what can be spent at some scope within a recurring window. The Claude API's beta List Spend Limits endpoint, `GET /v1/organizations/spend_limits`, returns these objects in its `data` array. Each object answers three questions: how much, over what window, and for whom.

**How much.** Two fields work together. `currency` is the ISO 4217 code of the organization's billing currency, and `amount` is a non-negative integer decimal string in that currency's minor unit. With USD the minor unit is the cent, which makes "50000" equal to $500.00. The `amount` can also be `null`, meaning that no numeric cap is configured at this scope. A `null` does not settle whether spending is limited; the effective report shows whether a limit applies.

**Over what window.** `period` is the length of the window that the limit resets over, and it takes one of three values: `daily`, `weekly` or `monthly`. The `amount` caps spend within each period.

**For whom.** `scope` states what the limit applies to. It is a tagged union: its `type` field selects the variant, and each variant carries the identifier for its scope. A per-user limit looks like this:

```json
{"type": "user", "user_id": "user_01WxYzAbCdEfGhJkMnPqRsTu"}
```

The remaining fields identify and describe the object. The top-level `type` is always `spend_limit`, and `id` is a unique tagged ID of the form `spl_...`. `created_at` and `updated_at` are RFC 3339 datetimes for creation and last modification. Two read-only fields, `auto_raise` and `is_enabled`, complete the object.